Airtree's Head of People wrote a detailed prompt for Claude Cowork that helps staff at the venture capital firm write their self-reviews, according to Airtree Partner Jackie Vullinghs. Airtree tracks goals, metrics and one-on-ones in Notion alongside its performance framework. Cowork triangulates that context and forms a view of the person's performance, wins and areas for improvement, calibrated to Airtree's own frameworks and goals.